The command `claude mcp add --transport http <name> <url>` adds a remote MCP (Model Context Protocol) server to Claude Code, and it also works for services that expose only an SSE (Server-Sent Events) endpoint. Claude Code attempts the HTTP transport first, then switches to SSE if the server doesn't accept HTTP. This automatic switch needs Claude Code v2.1.265 or later. SSE itself is deprecated, so prefer an HTTP server where one is available.

```bash
claude mcp add --transport http <name> <url>
```